The LaTeX output template in Anthropic's math-olympiad skill divides a written-up proof into two parts. Problem restates the problem exactly, with no paraphrase. Solution opens with a theorem stating the full result, including a yes or no answer or a specific value. Reused or structurally load-bearing lemmas come next, then the main proof in bold named steps, ending with a Conclusion of one or two sentences. The skeleton, with the template's comments removed, is:

```latex
\section*{Problem}

\section*{Solution}

\begin{theorem}
\end{theorem}

\begin{proof}[Proof of Theorem]
\textbf{Step 1: [Descriptive name — what this step accomplishes].}

\textbf{Step 2: [Name].}

\textbf{Step $n$: Conclusion.}
\end{proof}
```